**Q: When the stop reason is `tool_use`, has Claude already executed my function? I assumed it was just reporting that.**

It has not. `stop_reason: "tool_use"` in the Claude Messages API means Claude is calling a tool, and the next move is yours: run the tool and return its result. The result goes back in a user message as a `tool_result` block that references the call's ID:

```json
{"role": "user", "content": [{"type": "tool_result", "tool_use_id": "toolu_123", "content": "6912"}]}
```

Server tools differ in one respect. If a server tool call is still missing its result block, that call completes in a later response. Also, a request with Resumable Messages (beta) enabled should handle `tool_use` by the Resumable Messages procedure rather than these standard steps.